**First time writing tools for the Claude API. What does a badly written definition look like, so I know what to avoid?**

This one is a typical poor case:

```json
{
  "name": "get_stock_price",
  "description": "Gets the stock price for a ticker.",
  "input_schema": {
    "type": "object",
    "properties": {
      "ticker": {"type": "string"}
    },
    "required": ["ticker"]
  }
}
```

The description is a single short sentence, and `ticker` has no `description` at all. That brevity leaves Claude with many open questions about the tool's behavior and usage.

A good version states what the tool does, when to use it, what data it returns and what `ticker` means. It might say that the tool returns the latest trade price in USD, should be used when the user asks for a specific stock's current price, and takes a symbol such as AAPL for Apple Inc.